Building and managing PostHog insights through conversation with Claude is matched by six listed tools. Their exact names are `insight-query`, `insight-delete`, `insight-update`, `insights-get-all`, `insight-get` and `insight-create-from-query`. All six appear in the tool list of the PostHog connector, which is offered on the Claude marketplace at claude.com.